A documentary production company wants to archive a wrapped film's research before removing its project from Claude Enterprise. The developer's backup script downloads the uploaded files and stops there. The project is in the new projects experience, where Claude coordinates work in remote sessions.

Attachments are only one of three sources to export before calling the Compliance API's Delete project endpoint:

- The project's sessions.
- The project's attachments.
- The chats of the project's owner, because the delete can affect chats in any project or none.

To find the owner's chats, call List chats with the owner's ID in `user_ids[]` and leave out `project_ids[]`:

```
GET /v1/compliance/apps/chats?user_ids[]={user_id}
```

The session export has a known gap. The project's session list can omit some older sessions, and the delete can remove those anyway, so the listed sessions may be fewer than the deleted ones.